**Q: In the Zoom plugin's meeting-events webhook example, the signature check is the very first thing the endpoint does, right?**

No, it comes second. The "Meeting Details with Event Subscription" example in the Zoom plugin (anthropics/knowledge-work-plugins) works through three steps in a fixed order. First it looks for Zoom's URL validation challenge, the event named `endpoint.url_validation`, and answers it immediately. Next it verifies the webhook signature and rejects the request if the check fails. Only after that does it pass the meeting event to a handler.

```javascript
// 1. Handle URL validation challenge
if (req.body.event === 'endpoint.url_validation') {
  return handleUrlValidation(req, res, WEBHOOK_SECRET);
}

// 2. Verify webhook signature
if (!verifyWebhookSignature(req, WEBHOOK_SECRET)) {
  console.error('Invalid webhook signature');
  return res.status(401).send('Invalid signature');
}

// 3. Process meeting events
const { event, payload } = req.body;
```